**Briefing: headless Linux bots for Zoom meetings**

For a bot that runs on headless Linux, the bot-authentication reference in the Zoom plugin for Claude (anthropics/knowledge-work-plugins) directs developers to Zoom's official sample:

```bash
git clone git@github.com:zoom/meetingsdk-headless-linux-sample.git
```

Configuration lives in `sample.config.toml`. The SDK credentials go under `[credentials]`, and the meeting is identified under `[meeting]` either by a `join_url` or by a `meeting_id` with a `password`. Two tokens are optional:

```toml
[credentials]
client_id = "YOUR_CLIENT_ID"
client_secret = "YOUR_CLIENT_SECRET"

[meeting]
meeting_id = 123456789
password = "abc123"

# Optional tokens
zak_token = "..."   # For authenticated joins
obf_token = "..."   # For external meetings
```

The sample runs with `docker compose up`.

**The two tokens.** A ZAK (Zoom Access Key) token offers generic authentication and is good for any meeting. An OBF (On-Behalf-Of) token is tied to a specific attending user and is valid only for a specific meeting ID.

**Obtaining an OBF token.** The app first gets an OAuth access token, by the same method used for a ZAK, and needs the scope `user:read:token`. It then sends `GET https://api.zoom.us/v2/users/me/token?type=onbehalf&meeting_id={meeting_id}` with the header `Authorization: Bearer {access_token}` and reads the `token` field of the JSON response.

**Which credentials to enter.** The reference warns that development credentials work only for your own account. A bot meant for external meetings needs production credentials, and getting them involves a 4-6 week review.